A few creative experts once held the knowledge needed for professional AI video: which media model fit which shot, how to prompt it, and how to keep continuity across every model used. That left a wide gap between their work and what everyone else got from the same models before Runway Agent existed. In Anthropic's case study, Runway's Chief Product Officer Anthony Maggio framed the new question as "can anyone direct ten models to make one coherent piece," replacing the older "can the model make this shot."